**Q: Once Dispatch turns off for my Claude account, should I just rebuild all the scheduled tasks I made in it?**

Look before you rebuild. Scheduled tasks that you created in Dispatch fall into two groups. Those still on your computer stop running when Dispatch turns off for your account. Those that have already moved to the cloud keep running. In Claude Cowork, that move is automatic on Pro, Max, and Ultra plans, and on Team and Enterprise plans with Cowork in the cloud turned on. Click "Scheduled" in the left sidebar and check your scheduled tasks first, then set up again only the ones that stopped.